"Why doesn't the agent know about seat swaps?" asks a product manager at a concert ticketing service. A developer had written the new skill but forgot to list it in the agent's file. In projects managed with `ant apply` (`ant` CLI 1.30.0 or later), which builds Claude API resources from files, a path can be a glob, a wildcard pattern that matches many paths:

```markdown
---
name: Ticket desk
model: claude-opus-5-6
skills:
  - ../skills/*
---

You help fans with their bookings.
```

Under `skills`, the pattern references each skill it matches, meaning each directory with a `SKILL.md` at its root. Other matches, such as a README kept in `skills/`, are skipped. A path or glob with no match at all is an error.